The `session.usage` event has a fixed position in a Claude Managed Agents stream when a session pauses at its spend cap. It carries the final cost, and it comes immediately before the `session.status_idle` event whose `stop_reason.type` is `budget_reached`. A client that handles events in order and then breaks on that idle event has therefore already received the cost figure by the time it leaves the loop.